**`disableBundledSkills` and `CLAUDE_CODE_DISABLE_BUNDLED_SKILLS`**

`disableBundledSkills` and `CLAUDE_CODE_DISABLE_BUNDLED_SKILLS` turn off bundled skills in Claude Code. Their reach grew in version 2.1.359, released January 5, 2027: both began also turning off skills that come in built-in plugins. `/plugin-authoring` is one example of a skill that they started to cover with that release.